**Call queue policy subsettings in the Zoom Phone API**

`/phone/call_queues/{callQueueId}/policies/{policyType}` is the Zoom Phone API path for a call queue's policy subsettings. It identifies the queue by `callQueueId` and the policy by `policyType`, and it accepts three methods. The Phone reference of the partner-built Zoom plugin in Anthropic's knowledge-work-plugins repository lists POST to add a subsetting, PATCH to update one and DELETE to remove one.

```
POST   /phone/call_queues/{callQueueId}/policies/{policyType}   addCQPolicySubSetting
PATCH  /phone/call_queues/{callQueueId}/policies/{policyType}   updateCQPolicySubSetting
DELETE /phone/call_queues/{callQueueId}/policies/{policyType}   removeCQPolicySubSetting
```